A communications manager at a city parks department wants Claude for her team. A colleague suggests Anthropic's enterprise plan, and she asks whether a government office can use it and whether it holds federal cloud authorization.

Anthropic's Claude for government page describes Claude Enterprise in these words: "Not FedRAMP authorized today. For government uses that don't require it". The plan is open to her as a fit only where her team's use does not require FedRAMP authorization. Anthropic adds that Claude Enterprise has enterprise-level security features that meet many standards of highly regulated industry.

For a FedRAMP High offering, Anthropic has Claude for Government, though that product is not at full feature parity with Claude Enterprise.